Programmatic tool calling on Claude Platform on AWS lets Claude invoke your tools from code in a code execution container, using the Messages API. The supported models on this platform are:

- Fable: Claude Fable 5.2, Fable 5.1 and Fable 5
- Opus: Claude Opus 5.6, Opus 5.5, Opus 5, Opus 4.8, Opus 4.7, Opus 4.6 and Opus 4.5
- Sonnet: Claude Sonnet 5.6, Sonnet 5.5, Sonnet 5 and Sonnet 4.6
- Haiku: Claude Haiku 5.5